Sofia stepped away from her desk, and on returning found her pull request already merged, although she never clicked the button and Claude ran no merge command. Earlier she had set the pull request to merge automatically, then started a Claude Code watch, the ongoing work on checks and comments that `/ship` or `/steward` begins.

The code host did the merging. When auto-merge, or auto-complete, is on for a pull request, the host merges it once the checks and reviews allow. What Claude does during the watch can bring that about. Resolving a review thread is one example.

Claude Code blocks Claude's direct commands that turn on auto-merge when Claude acts without a message from her, but here the setting was already on. To prevent this outcome, she turns off auto-merge or auto-complete on the pull request.